**Telling a 400 from a 404 in a multi-organization report**

Lena's nightly report loops over a spreadsheet of her holding company's Claude Enterprise subsidiaries and fetches a plugin marketplace from each. Her `read:org_audit` key was created for all of the parent's linked organizations. One row fails with 400 and another with 404.

The report calls Get Plugin Marketplace in the Claude API's Plugins API and passes `organization_id`, the query parameter that selects a child organization to read. The two status codes point to different problems:

- **400:** the value is neither a UUID nor an `org_`-prefixed ID. A display name typed into the spreadsheet would cause this.
- **404:** the organization is not a child of the key's parent, or the Plugins API is not available there, as with an organization that has HIPAA readiness enabled.

Lena corrects the malformed value and checks the other organization's parent and eligibility.